**Q: Workaround idea for slow jobs under Claude's SDK tool runner: my function returns a "still running" result, and Claude calls the wait tool until it's done. Would that work?**

Both halves fail. The wait tool belongs to async tools, the Messages API feature that lets Claude keep working while a slow tool runs, and the tool runner (beta) doesn't support that feature.

First, a tool function in the runner can't return a result that says the tool is still running. Second, if Claude calls the wait tool, the runner treats it like any tool that it doesn't know and answers with its unknown-tool error, such as:

```
Error: Tool 'wait' not found
```

With the runner, Claude waits for each tool's result. Async tools require a loop that you write yourself.